**Briefing: the Construction Patterns file in the math-olympiad plugin**

The math-olympiad plugin, published in the GitHub repository anthropics/claude-plugins-official, is a competition math solver with adversarial verification. Its skill, also named math-olympiad, carries a reference file called `known_constructions.md`, titled "Construction Patterns". The file gathers methodological patterns for finding optimal constructions. Three are covered: spread vs cluster, the moment curve for distinctness, and spotting √n structure from brute-force results.

*Scope.* The file holds techniques and no solutions. It opens by stating "No specific problem answers", and it closes with an instruction to anyone editing it: "If you find yourself writing 'the answer to Problem X is Y,' delete it."

*A warning about symmetry.* The spread vs cluster pattern concerns optimization over permutations or configurations. It holds that the symmetric choice, meaning the identity, the diagonal or regular spacing, is often the worst case and not the best. The intuition "symmetric = optimal" breaks down when the objective rewards large substructures that symmetry prevents.

*A signal from small cases.* Another pattern tells the solver how to read computed data. After brute-forcing n = 2..8, the solver compares two fits to the resulting sequence, `an + b` and `an + b√n + c`. When the second fits better, the file concludes that the optimal structure has blocks of size √n. The next step is to look for a construction with a parameter k in which two costs compete and k = √n balances them. The file's example is k things, each of size n/k.